A wedding florist opens a new order sheet and finds a delivery date showing as `45337` and a 30% deposit rate showing as `0.3`. The calculations are right, but the cells are hard to read.

Anthropic's xlsx skill, in the anthropics/skills repository, explains that every new formula written with the Python package openpyxl needs its own `number_format`, the setting that tells a cell to display as a date, a percentage or currency. Nothing infers it, which is why a date shows as a number like `45337` and 30% shows as `0.3`.

Each new formula cell gets its format set explicitly. For a percentage cell, using the `0.0%` pattern that the skill specifies for percentages in financial models:

```python
sheet['B10'].number_format = '0.0%'
```

The florist's date and currency formulas each need a format of their own too.